Right after a chess training app tells Claude that a deep engine analysis has begun, the reply gets cut off by `max_tokens` in the middle of a tool call, and the app drops it. The last `user` message still holds the async call's first running result, the block saying that work has started. Then new output arrives.

On the Claude API, a message has room for one result per call, so the kind of new result decides the step. If the analysis is complete, the final result replaces the block alone, with the job ID or other identifier retained.

If the analysis is still running, the block stays unchanged and the new output is not sent yet. The app can keep it for the final result. To deliver it earlier, the app sends the request again and passes the output as a late result after Claude's response.